Patent claims in fluidics and catheters may recite a lumen, channel, bore, passage or conduit; electrical claims a contact, terminal, pad or lead; optical claims a lens, reflector, window or aperture. Fasteners and anchors bring barb, thread, projection, ridge, fin and tooth, while fasteners and joints bring socket, recess, pocket and cavity. Mechanical housings have hub, boss, flange, collar and shoulder; structural terms include wall, member, support, strut and rib; surfaces have surface, face and interface. These eight groups are the non-exhaustive `structural-term-cognate` families listed by the `/claim-chart` skill in Anthropic's claude-for-legal repository.